Atlan's Analytics Agent plugin in the Claude marketplace includes six skills: `accuracy-check`, `analytics-ask`, `analytics-build`, `analytics-demo`, `analytics-toolkit` and `eval-generation`. They come with a plugin that builds an agent to answer a user's data questions, working either on a demo or on the user's own data.